**Q: In step one of my pipeline the model has to call some tool, any tool. Does Claude Fable 5.2 let me require that?**

Not through `tool_choice`. Claude Fable 5.2 doesn't support forced tool use in the Messages API, and both ways of forcing a call return a 400 `invalid_request_error`:

```json
{"tool_choice": {"type": "any"}}
```

```json
{"tool_choice": {"type": "tool", "name": "..."}}
```

The first form is the one your step needs, and naming a single tool with the second form fails the same way. The setting to keep on Claude Fable 5.2 is `tool_choice: {"type": "auto"}`. If the reason for forcing the call was to get schema-valid JSON, combine `auto` with `strict: true` (strict tool use) or use JSON outputs. Neither is available in an organization with customer-managed encryption keys.